A mobile developer named Kwame has a pull request open on bitbucket.org, and Claude Code was meant to keep an eye on reviewer feedback for him. He started that with `/steward origin/release`. `/steward` begins a watch, which is Claude's ongoing work on a pull request that is already open. Now the session says `Watch its comments yourself`, and he has gone back to refreshing the browser tab.

The message means Claude can't see the comments. Kwame should type `/steward` again in a terminal, repeating the arguments he used the first time:

```
/steward origin/release
```

On bitbucket.org, one cause of this message is a token that lacks a scope. If Claude Code asks Kwame for a token at that point, he pastes a new one.